`retrieve` and `list` are the two lookup methods under `client.beta.sessions` that Python code uses to inspect Claude Managed Agents sessions (beta). The first takes a `session_id`, a string beginning with `sesn_`, and returns that session's details, among them `status` and `usage`. The second, called with no arguments, lists sessions.

```python
session = client.beta.sessions.retrieve(session_id="sesn_011CZxAbc123Def456")
print(session.status)
print(session.usage)

sessions = client.beta.sessions.list()
```